**Async tool calls: check the tool behind the call**

An async tool call on the Claude API gets a `status: "running"` result first and its real output in a later message, on models that support async tools. Eligibility comes from the tool that was called. That tool has to be a custom tool, and the request has to define it. A custom tool whose definition has been dropped from the request no longer qualifies. Keep the definition in every later request of the conversation, even after the call has ended, because the request otherwise returns a 400 error.